Porting firmware to a new microcontroller means a conversation that keeps growing. An embedded systems team's agent consults a stronger model many times along the way, and that model reads the long history on each consultation.

The advisor tool (Messages API, beta header `advisor-tool-2026-03-01`) can cache that reading. Its `caching` parameter turns on prompt caching for the advisor model's own transcript across calls within a conversation. The default is `null`, meaning off. To enable it, the team adds an object with `type` set to `"ephemeral"` and `ttl` set to `"5m"` or `"1h"`:

```json
{
  "type": "advisor_20260301",
  "name": "advisor",
  "model": "claude-opus-5-6",
  "caching": {"type": "ephemeral", "ttl": "1h"}
}
```

The object works purely as an on/off switch. It does not mark a breakpoint the way `cache_control` does on content blocks, and there is nothing to position: the server determines where the cache boundaries go.